**At what point does session content leave Anthropic's control?**

*Terse version: self-hosted Claude Managed Agents sandbox. When does conversation data become my job?*

The moment it arrives at your worker. In a self-hosted Managed Agents environment (beta), conversation content and tool outputs pass through the worker process you run and stay in your environment. From delivery onward, that content is outside Anthropic's data lifecycle controls, so Anthropic can't enforce any retention there. Anthropic also has no visibility into what the worker does with the content after receiving it. If the worker writes tool output to a log file, for example, deciding whether to keep, redact or delete that file is up to you, under your own policies.